**Q: We have a plugin that we'd love @Claude to have in every channel across the company. Do I really need to go add it channel by channel?**

There is no need. To add a skill or plugin to @Claude everywhere, add it to the org-level agent, the single agent that every organization has at the end of the configuration chain. The alternative is to add it to an identity profile bound at org scope. Either way, child agent scopes, meaning the overlays bound to a Slack workspace or channel, inherit it automatically. This advice comes from the `config-guide` skill of the claude-tag-troubleshoot plugin. Skills and plugins are inherited as a union, and every identity profile bound to any scope in the chain applies.